### First-connection retries for HTTP and SSE servers

First-connection retries in Claude Code cover HTTP and SSE Model Context Protocol (MCP) servers. When such a server's first connection fails with a transient error, such as a 5xx response, a connection refused, or a timeout, Claude Code retries up to three times. If the connection still fails, the server is marked as failed. These retries don't apply to the first connection of a stdio server or a WebSocket server. To try a WebSocket server again in an interactive terminal session, select **Reconnect** from its menu in `/mcp`.